To help CIOs and technical leaders move AI programs out of the pilot stage and into production, two companies combined their experience. Anthropic contributed its observations from enterprise deployments built on Claude, while Accenture contributed what it had seen while guiding implementations across industries and geographies. The practical blueprint that resulted, announced in September 2026, is the guide "Deploying AI from pilot to production."